`/v1/compliance/*` is the path under which the Compliance API endpoints live, and these endpoints do not accept an ordinary Claude API key. Such a key, recognizable by the prefix `sk-ant-api03-...`, authenticates calls to Claude models on the Claude API. Compliance calls take a Compliance Access Key (`sk-ant-api01-...`) or an Admin API key (`sk-ant-admin01-...`). On Claude Platform on AWS and on Claude Models on Google Cloud (Anthropic managed), the platform's credentials replace a key.